Two kinds of guidance sit in Lucía's team wiki at a meal-delivery startup. One page says how components are named and which directory they go in. Another lists the steps for releasing the app. She wants Claude Code to use both but is unsure whether they belong in the same place.

They do not. In Claude Code, conventions that apply all the time, such as naming rules or where files go, belong in the `CLAUDE.md` file. Procedures and reference material tied to a particular kind of task belong in a skill, which is a folder with a `SKILL.md` file whose description triggers it. Lucía puts the naming and directory rules in `CLAUDE.md`, since they hold for every task, and turns the release steps into a skill. A rule that Claude must be unable to skip goes in neither place; it belongs in a hook.